The checklist for `incident-investigate`, a skill in Anthropic's claude-tag-oncall plugin, says anomaly monitors have their own failure modes. "Below the band" does not mean "near zero", so the value should be compared with the same hour on previous same-weekdays. A burst inside the monitor's lookback window inflates the band, making normal traffic read low. A long dip drags the band down, so a "recovered" status may only mean that the detector adapted.